How does client code know that a requested summary was actually written? HTTP 200 alone doesn't settle it, since the Claude API also returns 200 when no summary could be produced. Success looks like this: the response contains a lone signed block of the `compaction` kind with nothing beside it, and `stop_reason` equals `"compaction"`. That shape is the successful result of on-demand compaction, the beta named `compact-2026-09-04`.